A request through the wrong workspace returns no error on the Claude API. This matters to a platform that keeps a zero data retention (ZDR) workspace for customers whom Anthropic approved and a 30-day retention workspace for the rest. A response that succeeds in the ZDR workspace says nothing about whether that end customer's approval still stands, and Anthropic can withdraw it. The platform learns the current state by checking the data retention exemption status on each user profile on a schedule.